**Q: First time building chat here. When a message comes in through the Zoom Video SDK for Web, how can I tell whether it was a direct message so I can style it differently?**

Read the `isPrivate` flag, a boolean in the message payload delivered by the `chat-on-message` event. The chat guide in the partner-built Zoom plugin (anthropics/knowledge-work-plugins) names this flag as the way to handle private messages. Its React `Chat` example uses the flag twice when rendering: once to add a `private` CSS class to the message container, and once to show a "(private)" badge after the sender's name.

```typescript
<div key={msg.id} className={`message ${msg.isPrivate ? 'private' : ''}`}>
  <span className="sender">{msg.sender.name}</span>
  {msg.isPrivate && <span className="private-badge">(private)</span>}
  <p className="text">{msg.message}</p>
</div>
```